**Q: I'm used to ending snippets with a `return` statement to get a value out. Should scripts for Claude's beta browser JavaScript action be written that way too?**

They should not. In the Claude API's beta Messages reference, the browser toolset's `javascript_exec` action (input type `BetaBrowserJavaScriptExecInput`) executes JavaScript in the page context and hands back the value of the last expression. The reference is explicit on the point: "Write the expression you want evaluated — do NOT use `return`."

This input yields the value of the sum, because the sum is the final expression:

```json
{ "text": "const a = 2; a + 3" }
```

Writing `return a + 3` at the end is the form to avoid.